**The `plugin` field on a hook's ask**

The `plugin` field names the plugin behind an ask that a hook makes on Claude Code's `tool.check` event. It is the engine's word, never the hook's, and no classifier's allow settles such an ask. The sec-default mod relies on this in its run past the user tier, which holds no person's plugin: any plugin named there is a built-in or an organization's. That ask therefore holds, and a person's plugin neither allows it nor rewords it.